To keep a shell command from executing before a person has seen it, a Claude Managed Agents session can announce the call and stop. In the assistant-ui quickstart from Anthropic's claude-quickstarts repository, the session emits `agent.tool_use` for the `bash` call, leaves it unrun, and reports `session.status_idle { stop_reason: { type: "requires_action", event_ids: ["sevt_..."] } }`. The setting behind this pause is `permission_policy: always_ask` on `bash`, declared in `agents/spreadsheet-analyst.md`.